A threat-intelligence app crashes on its settings page when it reads a program's status for a new customer. The value it expected to be an object is `null`.

In the Claude API, a user profile represents one end customer, and its `programs` field has a key for each Anthropic program, such as `cyber`. The app needs to handle these values for a key:

- `null` means Anthropic has no status to report for the program.
- An object with `status` set to `active` means the program applies to the profile.
- An object with `status` set to `pending` or `rejected` covers the cases where it doesn't apply.

The fix is to test for `null` before reading `status`. If Anthropic hasn't enabled programs for the app's own organization, every key comes back `null`, which is worth checking when no profile shows any status.